**If Anthropic's server trims my context, won't the signatures stop matching?** *Claude Opus 5.5, long sessions. I've avoided server-side compaction for that reason.*

You don't need to avoid it. The preserved-thinking check compares the conversation as you sent it, so the Claude API's own threshold compaction and context editing never count as edits. Server-side compaction and context management on the Claude Platform supply the shapes that the check honours, and on-demand compaction is among them, under the beta `compact-2026-09-04`.

The risk lies in doing the shrinking yourself. Truncation, client-side compaction and later trimming of old tool results all rewrite earlier turns between requests. After such an edit, the reasoning past that point is lost (`drop_block`) or the request fails (`error`).